Players of a live trivia stream get instant hints from Claude, and the developer turned on quicker responses by adding `speed: "fast"` to each Claude API request. During the final round those requests return 429 errors, while the stream's ordinary recap requests keep succeeding.

Requests with `speed: "fast"` use fast mode, which has its own rate limits, separate from standard rate limits. These limits apply to every model with fast mode, so headroom on standard limits says nothing about fast mode capacity. When a fast mode rate limit is exceeded, the API returns a 429 error with a `retry-after` header, and the hint service should wait that many seconds before retrying. It should also throttle fast and standard traffic separately.

Fast mode is in research preview for Claude Opus 5, and it isn't available on Claude Platform on AWS.